`toolset_name` is the field that marks a `tool_use` block as belonging to a toolset on the Claude API. For the computer toolset (`computer_toolset_20260801`), each call from Claude carries:

```json
"toolset_name": "computer"
```

The block's `name` holds the member tool, meaning the specific desktop action, such as `screenshot`, `left_click`, `type` or `zoom`. A single turn often contains several of these blocks.